**Approved** with **Finish setup** on the Enterprise Frontier Safeguards (EFS, in beta) application page in Anthropic's Verification Portal means that a company which applied from a vendor's link can go on to finish setup. **Setup isn't open for this organization yet** is a different result: the company is approved, but this particular organization can't accept the terms. For that result, the next step is to click **Contact support**.